During a design review, an architect named Mei-Lin was asked why her team's tool server had to remember things about each client just to understand its later calls. She wanted a documented explanation to bring back to the reviewers.

The Model Context Protocol (MCP) proposal SEP-2575, created on 2025-06-18, states the objection directly. It criticized the initialization handshake, the mandatory opening exchange that MCP required at the time, on two grounds. First, requiring the handshake forced client and server to establish state that was expected to persist for their subsequent communication. Second, bundling version, capability and identity negotiation into one phase implied a link between them, especially between exchanging capabilities and a mandatory connection lifecycle.

Mei-Lin can cite both points in her review notes. Since SEP-2575 is Final and preserved as a record of the accepted design, she points reviewers to the current MCP specification for binding rules.